Two recommendations fit at the end of any audit of a Claude application's eval, whether the audit surfaced serious defects or nothing at all. One is to keep changing the eval as production failures appear, cases saturate and the grading judge drifts, which is called treating it as a living suite. The other is to bring in a strong model from time to time, show it the cases, the scoring rubric and several graded transcripts, and have it point out labels that a reasonable person would dispute. Neither practice depends on the audit's result.